Closing checklist and deal team briefing is the last step (2M-e) of the M&A module in the cold-start interview of Anthropic's claude-for-legal corporate-legal plugin. Claude asks where the closing checklist lives, offering Excel, Smartsheet or a deal management tool as examples, and who owns updates to it. It then asks how the deal team is briefed: daily, weekly or by milestone, and by email, Slack or call. The final question is what the business side actually reads versus what is kept for the file.